**I've sat through AI courses that were all theory. Does Claude Academy's AI Fluency for Scientists leave me with anything I can actually use?**

It does: learners in AI Fluency for Scientists (beta) build three things. One is a workspace where Claude already knows your research, so you stop explaining it. Another is an agent that finds the new papers in your field and reports to you every week. The third is a five-task benchmark that shows whether a new model is better at your work. Most of the course's 40 lessons are hands-on exercises in Claude, and it is meant for working life scientists, with no AI experience needed.